In Claude Code and the Claude Agent SDK, a discrete task can be handed to a separate assistant that works independently and sends its results back to the main agent. That assistant runs with a context window of its own, a custom system prompt and a specific set of tool permissions. Anthropic's term for these specialized AI assistants, given in the March 5, 2026 guide "Skills explained," is subagents.